**Which egress modes an AKS cluster can use**

Blocking internet access for self-hosted Claude Managed Agents sandboxes on AKS depends on the cluster's network policy engine. With Cilium, the `closed` and `gateway` modes are possible once LocalDNS is turned off and the additional setup in the release archive's documentation is done. With Calico or Azure's engine, `egress.mode` remains `publicInternet`. Whatever the engine, sandboxes need a Pod Sandboxing pool with the label `cma.anthropic.com/sandbox-node=true` and the taint `cma.anthropic.com/sandbox-node=true:NoSchedule`, and a trial of the chart should precede real agent work. The engine is declared in `aks.networkPolicy`:

```yaml
aks:
  networkPolicy: calico
egress:
  mode: publicInternet
```